Fitting whole interview transcripts into an extensive context window, sharing projects whose knowledge files stay live-linked to the latest version of Google Docs, and getting prose that felt human rather than artificially structured were the three factors in one research company's choice of AI model. "We can input vastly more information—more interview transcripts, strategy documents, and research pieces," said founder David Boyle. On those grounds Audience Strategies picked Claude, including its Claude Projects feature, after evaluating multiple models.